**System messages as a home for operator-controlled files**

A system message, which Claude treats as coming from the operator, can carry an instruction file provided the operator alone controls that file. The application loads it once and appends each updated version to the Claude API conversation. Earlier copies remain, because on models with preserved thinking, such as Claude Opus 5.5, rewording or deleting a system message invalidates the thinking after it. Files that the user expects Claude to follow have a different permitted spot, the user message.